**My wrapper script applies skills first, scrapes their IDs, patches them into the agent files, then applies those. Is there a less fragile way?**

You can retire the script. In an `ant apply` project (CLI 1.30.0 or later), wherever the Claude API expects another resource's ID, you write the relative path to that resource's file. An agent lists `../skills/pr-summary` under `skills`, and a deployment sets `environment_id: ../environments/cloud.yaml`. Then apply everything together:

```bash
ant apply .
```

The command creates the resources in dependency order and fills in the real IDs, so neither manual ordering nor ID copying is needed.

One version condition applies: a path under `multiagent.subagents.predefined_agents` or `multiagent.workflows.predefined_agents` needs CLI version 1.40.0 or later.